**Showing Claude the screen and the pointer location**

To give Claude a picture of the desktop through the SDK computer toolset (beta, Python and TypeScript), the driver you write answers a `screenshot` or `zoom` call with a value that becomes one image block. That value is a `BetaScreenshotResult`. Pointer location travels as text instead: a cursor at x 640 and y 360 appears to Claude as `X=640,Y=360`, following the pattern `X={x},Y={y}`. The driver's `cursor_position` tool produces it by returning a `BetaComputerCursorPositionResult`. TypeScript code imports both types this way:

```typescript
import type {
  BetaComputerCursorPositionResult,
  BetaScreenshotResult
} from "@anthropic-ai/sdk/helpers/beta/toolsets";
```